**Our `spawn-runner` hook for Claude Code's self-hosted runner assumes it runs alone, and now instances overlap. Also, can a checkout hook abort a session start for good?**

The overlap comes from Claude Code 2.1.330 (November 20, 2026). It changed `spawn-runner` hooks to start while earlier ones are still running, up to the `--hook-concurrency` limit per orchestrator, which is 4 by default. If your hook can't run beside another, set `--hook-concurrency` to 1.

For the second question, have the checkout hook exit with status 108. The same release changed self-hosted runners to stop a session's start at once on that status, without trying other runners.